**Is it true Claude found over twenty security bugs in Firefox in just a couple of weeks?**

Yes. Anthropic's March 6, 2026 article, "Partnering with Mozilla to improve Firefox's security," reported that Claude Opus 4.6 found 22 Firefox vulnerabilities in two weeks. Of those 22, 14 were rated high-severity. According to Anthropic, the findings came with proofs-of-concept and candidate patches for Mozilla, so Mozilla received demonstrations of the flaws and proposed fixes along with the reports. These figures are Anthropic's own, and they apply to Claude Opus 4.6 over that two-week period.